An organization that already tracks its cloud spending in an Azure subscription can add Claude models to that same subscription's cost management. Charges for Claude usage arrive through the Azure Marketplace, measured in Claude Consumption Units, and applications reach the models with endpoints and authentication native to Azure. The offering that works this way is Claude in Microsoft Foundry.